A sailing-charter company brings in a contractor to write an inventory of everything its booking assistant uses, with no ability to change anything. The contractor receives `roles/claude.viewer` on Claude Models on Google Cloud (Anthropic managed). Agents, deployments and memory stores load, but the pages for keys, flagged cases and spending return HTTP 403.

The Viewer role bundles the `get` and `list` permissions on workspace resources only. Eight read permissions fall outside it:

- `externalKeys.get` and `externalKeys.list`
- `complianceReviewCases.get`, `complianceReviewCases.list`, `complianceReviewNotices.list` and `complianceReviewItems.get`
- `usageAnalytics.list` and `costAnalytics.list`

Among the predefined Google Cloud IAM roles, only `roles/claude.admin` carries these eight. That role also includes write permissions, so the company has an existing administrator pull those three parts of the inventory.